`managed-agents-2026-04-01` is the beta header that Claude Managed Agents requires. Managed Agents is Anthropic's hosted surface, in beta, for server-managed stateful agents. Anthropic's SDK sets the header automatically for every call in these four groups, which cover agents, environments, sessions, and vaults:

```text
client.beta.agents.*
client.beta.environments.*
client.beta.sessions.*
client.beta.vaults.*
```

Code that uses those SDK calls does not need to add the header itself.